Building a production-ready web application by conversing with Claude was 20x faster than traditional coding on one platform open to developers and non-engineers alike, Anthropic said in its November 2025 article "Building AI agents for startups." Over one million people were active on it each month, and it took under six months to reach $40M ARR (annual recurring revenue). The platform was Lovable.